Claude's reply to a batched request arrives as a message made of content blocks, and C# code pulls the text out with LINQ: `Select(b => b.Value)` unwraps each block, `OfType<TextBlock>()` keeps the text blocks, and `text.Text` gives the string. With the Anthropic C# SDK's Message Batches support, that message is available as `ok.Message` after a true return from `TryPickSucceeded`.

```csharp
if (item.Result.TryPickSucceeded(out var ok))
{
    foreach (var text in ok.Message.Content.Select(b => b.Value).OfType<TextBlock>())
    {
        Console.WriteLine(text.Text);
    }
}
```